Which calls break, which Python version is now the minimum, and which command installs the new release? Anyone taking the Anthropic Python SDK from 0.x to 1.x faces those three questions. One document answers all of them, showing the breaking changes as code before and after the change. It sits on the `main` branch of the `anthropics/anthropic-sdk-python` repository on GitHub and is named `MIGRATION.md`.